Looking at logs and incidents through third-party MCPs is something the new Claude models were getting quite good at, according to Cognition co-founder and CPO Walden Yan, who named no specific version. He raised it while telling Anthropic that maintenance and bug fixing, rather than building new software, make up much of engineering work. An agent that automatically starts responding to bugs would be massively helpful in freeing up people's time, Yan said, and the agent he had in mind was Cognition's Devin.